**Q: What do everyday calls look like in Zoom Rivet, say scheduling a meeting or pulling a month of recordings?**

The partner-built Zoom plugin's OpenAPI reference, in anthropics/knowledge-work-plugins, shows three calls on a Zoom Rivet client named `zoom` (created with `new Zoom({ accountId, clientId, clientSecret })` from `@zoom/rivet`, Zoom's official API client library):

```typescript
const meeting = await zoom.meetings.create({
  userId: 'me',
  body: {
    topic: 'My Meeting',
    type: 2,
    duration: 60,
  },
});

const users = await zoom.users.list();

const recordings = await zoom.cloudRecordings.list({
  userId: 'me',
  from: '2024-01-01',
  to: '2024-01-31',
});
```

`zoom.meetings.create` takes a `userId` and a `body` holding `topic`, `type` and `duration`. `zoom.users.list()` is called with no arguments. `zoom.cloudRecordings.list` takes a `userId` plus `from` and `to` date strings that set the range, here January 2024.